**Will the clinic plugin ping me automatically when a deadline is a week out?**

It won't. The `/deadlines` skill in the legal-clinic plugin (anthropics/claude-for-legal) does have warning thresholds, which it reads from `~/.claude/plugins/config/claude-for-legal/legal-clinic/CLAUDE.md` and which default to 14, 7, 3 and 1 days before the due date. Those warnings do not surface by themselves, though, because the plugin has no scheduled or agent behavior. They appear when someone invokes `/deadlines`, or `/status`, which routes to the deadlines skill for its deadline checks. On each such run, the report pulls forward anything that has reached a warning threshold.